"NSDAP Archiv - DER SPIEGEL" is a plugin listed in the Claude marketplace on claude.com. Its listing describes its function in one line: "Search for NSDAP party members." NSDAP is the abbreviation for the Nazi Party, so the plugin is a way of looking up people who belonged to that party. The listing carries an "Add to Claude" button, through which a user adds the plugin to Claude.